**Name the destination before Claude sends code to another repository**

If you want Claude Code to push to a third-party repository, run `gh repo fork`, or open a pull request against another organization or repository while in auto mode, name the external target yourself. Without that, the action is blocked by default. The same condition governs redirecting pushes: `git remote add` and `git remote set-url` are stopped unless the new remote was named by you. This rule is applied by the auto mode classifier, the model that judges actions in the `auto` permission mode.